Hold off on revoking any certificate, and contact your Anthropic account team for the fingerprint of the certificate authority (CA), when your Claude Enterprise MCP tunnel is on an older release. Waiting matters because revoking a CA makes requests fail immediately wherever an install still uses it. This rule of asking first and revoking nothing in the meantime covers every tunnel release earlier than 3.0.0.